The membership-email assistant for a climbing gym chain has no database column for Claude's customer record. Its developer figured that calling the create method with the gym's own ID would hand back the same record each time, so the code calls it whenever the billing page loads.

User profiles on Claude Platform don't work that way. A user profile stands for one of your customers, and in Linked billing (Claude Platform OAuth beta) its ID tells Anthropic whom to bill. Each create request makes a new profile, even when `reference_id`, your own ID for the customer, repeats.

Make the call a single time, as in this Python SDK example:

```python
profile = client.user_profiles.create(
    name="Example Customer Inc.",
    external_user_details={"reference_id": "cust_2abc3def"},
)
```

The response holds an `id` such as `uprof_01HV9Z`. Add the missing column, store `profile.id` with the gym's record, and read it from there afterward.